A backend engineer at a small logistics company has built a shipment-tracking assistant on Claude. Her team is planning next year's work, and she wants to hear how quickly the most advanced models are improving and what that should mean for someone in her position.

Anthropic's Code with Claude event listed a session on that question, titled "The Capability Curve." Its description opened with a claim: "Frontier models are getting more capable, fast." It then named two subjects, where the capability curve is going and what that means for developers building on Claude.

The session fits her question because it was described as covering both the direction of model progress and the consequences for people who build on Claude. She can find its listing at https://claude.com/code-with-claude/session/tyo-the-capability-curve.